**When customer-owned storage is unavailable to an organization**

Some organizations cannot use customer-owned storage, the beta Enterprise Frontier Safeguards (EFS) feature for holding Sealed Safety Data in their own cloud bucket. Such an organization finds out when it tries to register a bucket through the Claude Admin API and the request fails. To confirm that eligibility is the cause, read the field `error.details.error_code` in the response body. A value of `organization_not_eligible` identifies this case.